Filtering and grouping on `/v1/organizations/usage_report/messages` work over the same seven dimensions: API key, workspace, model, service tier, context window, data residency and speed. Each one can restrict which usage is reported or group the results. The endpoint belongs to the legacy Usage and Cost API, supported for Claude Console organizations on Claude Platform. The Usage and Cost Analytics API, which is in beta and recommended for new integrations, offers more grouping and filtering dimensions.